**Code review: session query for an operations dashboard**

The change under review calls List Sessions, the beta Claude API endpoint for Managed Agents on Amazon Bedrock. The intent is to show version 3 of one agent's sessions that are running or idle, created during March 2026, oldest first. The submitted requests were:

```
GET /anthropic/v1/sessions?agent_version=3&statuses[]=running&created_at[gt]=2026-03-01T00:00:00Z&created_at[lte]=2026-04-01T00:00:00Z
GET /anthropic/v1/sessions?agent_version=3&statuses[]=idle&created_at[gt]=2026-03-01T00:00:00Z&created_at[lte]=2026-04-01T00:00:00Z
```

**1. The version filter has no effect.** `agent_version` is an integer that applies only when `agent_id` is set too. Add the `agent_id` of the agent whose sessions you want.

**2. One request is enough.** `statuses[]` can be repeated, and a session matches if it has any of the listed values. The allowed values are `rescheduling`, `running`, `idle` and `terminated`.

**3. The time bounds are reversed at the edges.** `created_at[gt]` is exclusive, so a session created exactly at midnight on March 1 is dropped. `created_at[lte]` is inclusive, so one created exactly at midnight on April 1 gets in. The pair that matches a calendar month is `created_at[gte]` (at or after) with `created_at[lt]` (strictly before).

**4. The sort direction is wrong.** Results are ordered by `created_at`, and `order` defaults to `desc`, which puts the newest first. Oldest first needs `order=asc`.

Suggested replacement, wrapped here for readability:

```
GET /anthropic/v1/sessions
    ?agent_id=agent_011CZkYpogX7uDKUyvBTophP
    &agent_version=3
    &statuses[]=running
    &statuses[]=idle
    &created_at[gte]=2026-03-01T00:00:00Z
    &created_at[lt]=2026-04-01T00:00:00Z
    &order=asc
```